**Matcher scope for auto-approving `PermissionRequest` hooks**

The `matcher` of a Claude Code `PermissionRequest` hook decides which tools' permission prompts the hook answers, and for a hook that returns `"behavior": "allow"` it should be as narrow as possible. A matcher of `.*`, or one left empty, would auto-approve every tool permission prompt, including file writes and shell commands. A single tool name such as `ExitPlanMode` confines the approval to that tool and leaves other prompts unaffected.